**Q: My understanding is that a HIPAA or FERPA restriction simply means "Metadata only" everywhere, SDK included. Accurate?**

It's off in two ways. First, the restriction removes more than Metadata only does. For an organization with a HIPAA or FERPA data-handling restriction with Anthropic, Claude API OpenTelemetry destinations export just metadata regardless of their content mode (the setting for whether prompts and responses are included), and they also omit three items:

- `user.id`
- refusal categories
- the `custom_id` of batch requests

Second, it doesn't reach the SDK. Spans emitted by the Anthropic SDK aren't affected by the restriction, so each SDK client follows its own content mode: `metadata_only` by default, or `content` if you configure it that way.